Whether a member of a Claude Enterprise organization reaches a person at Anthropic or gets AI support depends on group membership once the Support contacts feature is on. Belonging to a designated group opens the route to human support. Other members are served by AI support, which deals with most questions instantly, unless they are Admins or Owners and the Always include Admins and Owners box is checked.